One VS Code customization accompanies the Dev Container Feature that installs the Claude Code CLI. Besides installing the command-line tool globally, the `claude-code` feature in anthropics/devcontainer-features names a single editor extension among its customizations, and its README lists no others. The identifier of that VS Code extension is `anthropic.claude-code`.